List Work Items is a GET endpoint in the beta Environments API of the Claude API. It lists the work items in an environment. The environment's ID, `environment_id`, is the one placeholder in the path, which ends in `work` with no work item ID after it:

```
GET /v1/environments/{environment_id}/work
```